Nerea Igwe coordinates volunteers for a community food bank, and nearly all of the planning happens in Slack. Requests get agreed in a thread and then slip out of sight as the channel moves on. She wants a way to track who is doing what without moving everyone to another system.

One match in the Claude marketplace is Chaser, listed there as a plugin under the line "Task management and project tracking inside Slack." Its listing describes it as a Slack-native project management and task app built for teams that already work in Slack, which is how Nerea's group operates. To use it with Claude, she opens the Chaser page at claude.com/marketplace/plugins/chaser and selects "Add to Claude," which opens in a new tab.